**Finding the page images from a PDF read**

An engineer at a publishing house, Nadia, wants her Python app to display the catalog pages her agent just looked at. The result she received for the PDF has no `base64` key, only a directory name and a number.

She is looking at the `"parts"` output of the `Read` tool in the Claude Agent SDK for Python, which describes a PDF whose pages were extracted as images. Under `file` are `filePath`, `originalSize` in bytes, `count` (how many pages were extracted) and `outputDir` (the extraction directory). The optional `firstPage`, which sits beside `file` and not inside it, is the document page number of the first extracted page.

```python
def parts_label(output: dict) -> str:
    f = output["file"]
    return f"{f['count']} pages, first page: {output.get('firstPage')}"
```

Although `outputDir` names a directory, Nadia should read the page images from the `ToolResultBlock` content.